**My understanding is that if Claude Code can't find my main model, it moves to my fallback and stays there. Do I have that right?**

Yes, from Claude Code 2.1.152 onward. When the primary model is not found, Claude Code switches to the model you configured with `--fallback-model` and uses it for the rest of the session. Before that release, every request failed in this situation. The switch depends on your having configured a fallback model.

Version 2.1.152 made a separate change as well: auto mode stopped requiring opt-in consent.